`sandbox.credentials` in Claude Code's `~/.claude/settings.json` holds two lists that limit what sandboxed Bash commands can access. Entries in `files` have a `path` and a `mode`, and entries in `envVars` have a `name` and a `mode`. This example denies two credential locations and one variable:

```json
{
  "sandbox": {
    "credentials": {
      "files": [
        {"path": "~/.git-credentials", "mode": "deny"},
        {"path": "~/.kube", "mode": "deny"}
      ],
      "envVars": [{"name": "GITHUB_TOKEN", "mode": "deny"}]
    }
  }
}
```

Blocking Claude's Read tool as well takes a separate `Read` deny rule.